**What Zoom MCP is good for**

Zoom MCP, the Zoom tool surface that Claude reaches through MCP, suits four kinds of work according to the `zoom-mcp` skill of the Zoom plugin, a partner-built plugin in Anthropic's `knowledge-work-plugins` repository:

- semantic search across meetings
- retrieval of meeting-linked assets
- recording-resource retrieval
- Zoom Docs creation from Markdown

Three of the four uses find or fetch existing meeting material, and the last one produces a Zoom Doc. Meeting create, update, list and delete operations are absent from the list, because the skill assigns those to the Zoom REST API.